Elena, a finance analyst, opens Anthropic's usage dashboards to see what her company's developers spent on Claude Code last month and finds nothing, even though the developers use it daily. The company runs Claude Code through Amazon Bedrock.

The dashboards are empty by design. On Amazon Bedrock, Google Cloud's Agent Platform, and Microsoft Foundry, Claude Code is billed per token to the company's cloud account. Claude Code does not send metrics from the company's cloud back to Anthropic, so neither the analytics dashboards nor the Claude Code Analytics API cover this usage.

Elena should look in the cloud provider's billing console, which is also where the spend controls live. For costs broken down by person, the company needs one of three additions: OpenTelemetry export from developers' machines, a self-hosted Claude apps gateway, or an LLM gateway.